**Video stuck at 360p in a Zoom Video SDK web app**

A web app can ask for HD with `{ hd: true }` and still get 360p video. According to the troubleshooting guide in the Zoom plugin for Claude (anthropics/knowledge-work-plugins repository), the possible causes are network conditions, a browser that doesn't support HD, and a missing SharedArrayBuffer. The recommended response is to request HD only where it is supported and to fall back to plain `stream.startVideo()` everywhere else. The media stream method that makes this decision is `isSupportHDVideo()`.

```javascript
if (stream.isSupportHDVideo()) {
  await stream.startVideo({ hd: true });
} else {
  await stream.startVideo();
}
```